**Claude won't make a new deck from my Word doc. Why?**

*Asked it to spin up a fresh PowerPoint file from my report. It didn't create one.*

Claude cannot create, open, close, or switch files directly when working across Microsoft 365 apps, the mode in which it coordinates the Excel, PowerPoint, Word, and Outlook add-ins. Those file steps are yours. Create and open the presentation in PowerPoint, keep the Word report open, have the Claude for M365 add-in open in both apps, and confirm that "Let Claude work across files" is on in each add-in's Settings. Claude can then summarize the document into slides. The feature needs a paid plan (Pro, Max, Team, or Enterprise) and is not supported through Amazon Bedrock, Google Cloud Vertex AI, Microsoft Foundry, or an LLM gateway.